# How Claude Code stays up to date

The way Claude Code updates follows from the way it was installed.

A native installation maintains itself. Claude Code looks for a new version at startup and again periodically while it runs. The download and installation happen in the background, and the new version takes effect the next time you start Claude Code. The release channel controls timing: updates arrive either immediately or on a delayed stable schedule. Auto-updates can also be disabled entirely.

Installations from Homebrew, WinGet, apt, dnf, and apk do not auto-update by default. Homebrew users upgrade the cask that they installed, and WinGet users upgrade the package:

```bash
brew upgrade claude-code          # stable cask
brew upgrade claude-code@latest   # latest cask
```

```powershell
winget upgrade Anthropic.ClaudeCode
```

Homebrew and WinGet users can hand this task to Claude Code by setting `CLAUDE_CODE_PACKAGE_MANAGER_AUTO_UPDATE` to `1`. When a new version is available, Claude Code runs the upgrade in the background and shows a restart prompt if it succeeds. No software other than the Claude Code package is touched. The opt-in has two limits. Windows locks the executable while Claude Code is running, so a WinGet upgrade may fail, in which case Claude Code displays the manual command. The apt, dnf, and apk commands need elevated privileges, so those installations stay manual.

An npm global install has its own failure case. If the npm global directory isn't writable, auto-update can't proceed. Claude Code then shows a one-time notice at startup, and the `claude doctor` command lists the available fixes.